**Variant or not? A comparison for Claude Commerce Agents catalogs**

In Anthropic's anthropics/commerce-agents repository, a variant is a record with `option_values`, a `variant_of` pointer to its family, and its own id, price and stock. A family is the record with `options` (size: twin, queen, king, for instance), and a record without options is plain. The distinction matters for writes: the cart, price updates and restocks accept a plain id or a variant id, while pause, promotion and content edits may name a family. Several things resemble variants and are handled otherwise.

| Case | Handling |
|---|---|
| Price or availability computed per request: a nightly rate for searched dates, a fare for a party size, a seat | The request's dimensions come in as search filters, and the returned record is a quote for that context |
| Siblings that differ beyond option values: ticket tiers with their own sections and fees, plan tiers with their own allowances | Separate records grouped by an attribute |
| One product offered by several sellers at different prices | A record carries one price, so return the offer you would sell, or list every offer as its own record |
| Built-to-order products, bundles, menu items with modifiers | Choices travel as request attributes or in your own cart extension, and the backend prices them |
| Goods priced by measured weight | Sell fixed packs, because quantity counts whole units |

Two of these rows leave room for variants. A booking engine whose room types are stocked and priced apart may still list them as variants of a property, and fixed packs of weighed goods may themselves be variants. The travel example prices its stays as per-request quotes, and the entertainment example groups its separate records by attribute.